# Pre-launch checklist for a workload on Claude Platform on AWS

Work through these items before sending production traffic to Claude Platform on AWS, the offering in which Anthropic operates Claude and AWS handles access and billing.

- [ ] **Credential type.** Choose AWS IAM with SigV4 request signing or a Claude Platform on AWS API key. The Amazon Bedrock API key is the key type for the Bedrock offerings, `bedrock-mantle` and `bedrock-runtime`, which also accept IAM (SigV4).
- [ ] **Network path.** Decide whether to reach the endpoint from a VPC over AWS PrivateLink, which is supported.
- [ ] **Workspace creation time.** Look up whether the workspace predates September 18, 2026, 00:00 UTC. For such workspaces, request processing, data storage and inference might take place outside AWS. Otherwise Anthropic uses AWS infrastructure for requests, inference and stored content (prompts, outputs, files, Skills, batches). In both cases, subservices might change without notice.
- [ ] **Inference geography.** If inference should stay in a specific geography, set `inference_geo` on every request, because the parameter applies per request.
- [ ] **Retention baseline.** Expect the same data retention policy as on the first-party Claude API. Zero Data Retention (ZDR) has to be requested through the Anthropic account representative, and the arrangement might not apply to every model.
- [ ] **Model check under ZDR.** Claude Opus 5.6 and the other Covered Models require 30-day data retention unless the organization qualifies to use them under ZDR. Ask the account representative about eligibility. If the answer is no, leave ZDR workloads on a model without this requirement, or use one of the other ways to use a Covered Model.